**`settingSources` / `setting_sources` (Claude Agent SDK)**

`settingSources` (TypeScript) or `setting_sources` (Python) tells a Claude Agent SDK session which filesystem settings to load. With default options, the agent reads the same user, project and local settings files as the Claude Code CLI. The list you supply also controls which CLAUDE.md files load. This TypeScript example loads the project's shared settings and skips user and local settings:

```typescript
const options = {
  settingSources: ["project" as const],
};
```